**Q: I remember trying to read the older MCP spec and feeling like I had to dig through RPC plumbing to see what data a request actually held. Was that just me, or a recognized problem?**

It was a recognized problem, and one of the motivations behind SEP-1319, a Model Context Protocol (MCP) proposal created on 2025-08-08. The proposal called it reduced clarity. At that time the specification tightly coupled each request's data payload to the JSON-RPC method transporting it, so developers had to mentally parse the JSON-RPC transport structure merely to understand the core data being exchanged. That added cognitive load and made the specification hard to read and hard to implement correctly. SEP-1319, now Final, addressed this by giving payloads their own named definitions that method definitions reference.